**Different OAuth settings for each server in the MCP Inspector**

A QA engineer at a logistics firm tests three remote MCP servers. One has its own registered client, another signs in through the company identity provider, and the third needs a particular set of scopes. She keeps these differences in a spreadsheet and wonders where they belong.

In the MCP Inspector, they belong in each server's `oauth` block in the catalog file. That block is per server and holds the client id and secret, the scopes, the enterprise-managed flag, the DPoP setting (sender-constrained tokens), and the step-up policy (what happens when a request needs scopes the current token lacks). Turning on DPoP for just one server, for instance, looks like this in that server's entry:

```
"oauth": { "dpop": true }
```

Install-level settings, such as the client metadata URL and the enterprise IdP, live in `~/.mcp-inspector/storage/client.json` instead.